**Printing what an agent has memorized**

Printing each saved file with its text takes one list call and a loop in the Anthropic Python SDK. The files live in a memory store, the Claude Managed Agents container that keeps text files across sessions (public beta; the API may change). Fetch the listing in full view, iterate over `page.data`, keep only items where `memory.type == "memory"`, and output `memory.path` followed by `memory.content`.

```python
page = client.beta.memory_stores.memories.list(store.id, view="full")
for memory in page.data:
    if memory.type == "memory":
        print(memory.path)
        print(memory.content)
```